**Q: How big is the Zoom Whiteboard API? Base URL and endpoint count, please.**

According to the Whiteboard reference in the Zoom plugin, a partner-built Claude plugin in Anthropic's knowledge-work-plugins repository, the base URL is `https://api.zoom.us/v2`. The API has 32 endpoint operations, where an operation is one HTTP method on one path. They are spread over 21 path templates and grouped under 8 tags. Project holds 12 operations, Document 5 and Collaborator 4. Archiving and Export have 3 each, File and Import have 2 each, and Settings has 1. Those tag counts add up to the total of 32.